**Timeline: one contact read through the Common Room Contact Signals guide**

This hypothetical history follows a single contact at a customer account. Each stage is interpreted with the Contact Signals Interpretation Guide, a reference file in the contact-research skill of the partner-built Common Room plugin for Claude.

**First touch.** The contact opens an email from the seller. Under the guide, an open shows that she is actively aware of the seller's organization. When she later replies, the reading moves up, because a reply shows higher intent.

**First meeting.** She attends a demo. The guide takes an attended meeting as an established relationship and asks that the meeting type be noted, for instance demo or QBR (quarterly business review).

**Steady period.** Her activity appears consistently across multiple channels. This pattern, in the guide's reading, marks a champion or highly engaged user, which makes her a high-value contact.

**30+ days without activity.** The relationship is now cooling, and the guide considers a gentle check-in appropriate.

**90+ days without activity.** She counts as dormant. The guide says that such a contact may need re-engagement from a different angle.

**Sudden return.** Her activity spikes after the long silence. The guide does not assign a cause to a spike after dormancy. It says that something changed and that the reason should be investigated.

**New employer.** Some time afterward she takes a job at another company. The guide treats a recent job change as a warm intro opportunity at the new company, and it notes that the relationship may shift at the old one.